Short on time, a developer of a Claude-based code-review bot points a coding assistant at the repo and asks it to invent test cases from scratch. The resulting pull requests are toy examples, and he spends the afternoon asking for harder ones.

Generating inputs for an eval (a graded test of an app's outputs) from the codebase is an option in the `/claude-api build-eval` workflow. It means reading the system prompt, tool descriptions, docs and tests, then producing candidate inputs that exercise the flow. It is the lowest-fidelity source, ranked below production logs, bug reports and hand-written examples.

Done cold, it disappoints: evals synthesized with nothing real to anchor on come out simplistic, and steering them afterwards costs more than writing cases would have. The workflow therefore collects three to five real examples and a sentence on what makes a case hard before synthesizing anything.